# What deleting a Claude Tag session removes, and what it leaves

Claude Tag records Claude's work in Slack as sessions. A session's transcript holds the messages Claude was shown, what it retrieved, and what it said and did. Enterprise organizations with the Compliance API enabled can delete a session by ID through a beta endpoint. The deletion is narrower than erasing everything connected with a conversation.

The direct effect falls on the session itself. The API no longer returns the session or its transcript, although some data about the session remains. Claude halts whatever it was doing in that session, and unsaved output is lost.

Several things live outside the session and survive it. Memory, meaning the notes Claude saved, stays in place. So do artifacts, the pages the session published to claude.ai. Where the session ran on self-hosted runners, the files it left there remain until the organization deletes them, and work the session hadn't pushed can be lost.

Routines, the scheduled and run-once tasks set up in channels or direct messages, survive as well. A routine that ran in the deleted session can carry on in a new session, or it can end up paused or turned off. The **Scheduled work** tab shows a channel's routines.

Slack's copy is untouched too, and this has a consequence that is easy to miss. The next time someone mentions Claude in the thread, Claude opens a new session and reads the thread again, its own earlier replies included. Any message still in Slack can therefore return in a fresh transcript. Keeping a message out of that transcript requires deleting it in Slack first.